An insurance-claims intake form sends Claude an ordinary request and gets an error before any text is generated. The primary model accepts the same request when the developer removes the named backup models.

The cause is up-front validation in server-side fallback, the beta Claude API feature (header `server-side-fallback-2026-07-01`) that retries safety-classifier refusals. With a `fallbacks` list, the API checks the request against every named model before the first attempt starts. Once each entry's settings resolve, the request has to be valid as if sent directly to that model. The fix is to adjust the entry or remove the incompatible model.

Schemas have an exception. The API can accept a schema that it can't enforce on a fallback model. In that case it skips that model and all later entries, and the form receives the refusal.